Samir handles accounts at an ad agency, and his list has turned into vague lines that don't say who is owed what or when. He wants a consistent way to write entries.

The task-management skill of the productivity plugin in anthropics/knowledge-work-plugins lists conventions for `TASKS.md`, the shared task file. The task title is bold for scannability. A task includes "for [person]" when it is a commitment to someone, "due [date]" for a deadline, and "since [date]" when it is a waiting item. Additional context goes in sub-bullets. Two of Samir's entries could look like this:

```markdown
- [ ] **Send campaign recap** - for Nadia, due March 3
  - Include the radio results
- [ ] **Logo approval** - since February 20
```

The first line is a commitment with a deadline, and the second is an item he is waiting on.